One rate limiter guards all outbound Claude traffic in a construction-bidding app. Its author set it to the Claude Managed Agents figures, 300 creates and 600 other requests per minute, and sends blueprint uploads and skill management calls through it too. A reviewer asks whether those numbers cover uploads.

They do not. The Files and Skills endpoints of the Claude API follow the standard tier-based [rate limits](https://platform.claude.com/docs/en/api/rate-limits). The Managed Agents per-organization request-per-minute limits are defined for other groups: 300 and 600 for Agents, Sessions and Vaults, and 60 with 5 concurrent for Environments.

The app should give Files and Skills calls a separate limiter, configured from the standard limits for its tier. These two APIs also differ in status: Files and Skills are out of beta and need no beta header, while agent and session endpoints require `anthropic-beta: managed-agents-2026-04-01`.